**In the RAG walkthrough from Claude Academy's Vertex AI course, the medical chunk mentions a "bug". Why does the software engineering chunk end up in Claude's prompt instead?**

The retrieval-augmented generation (RAG) pipeline picks the chunk whose embedding, a numeric representation of the text, is closest to the embedding of the user's query. The query embedded in the example is "I'm curious about the company. In particular, what did the software engineering dept do this year?"

Closeness is measured by cosine similarity, which runs from -1 to 1, with 1.0 meaning that two vectors point in the same direction. The query scores 0.983 against the Software Engineering chunk and 0.398 against the Medical Research chunk. Software Engineering is therefore the most relevant context, and it is the chunk placed in the prompt for Claude.